**Q: If I write a skill for Claude, it's locked to Claude, right? I assumed the format was proprietary.**

The format isn't proprietary, because Anthropic published Agent Skills as an open standard. In "The Complete Guide to Building Skills for Claude," Anthropic says it believes that skills, like MCP, should be portable across tools and platforms, and that "the same skill should work whether you're using Claude or other AI platforms."

Anthropic adds one qualification. Some skills are designed to take full advantage of a specific platform's capabilities. Authors of such skills can note this in the skill's compatibility field.